The audience for a shared skill determines which capability a Claude Enterprise custom role has to grant. Reaching particular people takes Share skills and plugins with org members, and reaching a group takes Share skills and plugins with groups. Distributing skills to the whole organization at once takes Share skills with the full organization. Building or uploading a custom skill is controlled by Create skills.